Claude Code's system prompt flags, such as `--system-prompt` and `--append-system-prompt`, had a side effect before v2.1.265: passing any of them switched off system prompt recording, the default in which the prompt from a conversation's first request is saved and reused. On those versions, keeping recording active alongside custom prompt text required adding `--system-prompt-snapshot on` to the command.

```bash
claude --append-system-prompt "Always use TypeScript" --system-prompt-snapshot on
```